A warehouse team uses the Claude API to sort supplier emails and has too many mixes of model, effort and thinking to run on its full eval. One developer grabs the first few emails in the file, which are all easy, for a fast screening.

A measured latency search does screen such configurations with a quick first pass, but the subset of tasks must meet three conditions. It is stratified, so the kinds of email in the eval are represented. It is large enough for the chosen percentile, the point in the spread of waits that the team is judging by. It also keeps the hardest tasks.

The team writes this subset into its decision rules before the first comparison runs, then uses it for the quick pass.